**I'm new to all this. Would Anthropic's retail AI guide help me work out which jobs in a retail business are actually worth pointing AI at?**

That is one of its stated aims. Anthropic's "The enterprise AI transformation guide for retail" says readers will learn how to identify high-impact use cases, meaning specific applications of AI, that are particular to retail. The foreword describes the range with four examples: customer service automation, content generation, demand forecasting, and inventory optimization. These are given as a span, running from the first two through to the last two.